Where does a developer choose a model and write out a system prompt when defining an agent visually? A full-width editor is provided for the prompt, and the model is picked as part of the same field. That field sits alongside three others, for MCP servers, tools and skills, and together they make up the agent definition for Claude Managed Agents. The interface that guides a developer through each of them is the Claude Console agent builder, currently in beta.